**`stop_reason` `end_turn` after a workflow run**

`end_turn` on a `session.status_idle` is withheld in Claude Managed Agents (beta) until the agent has read the ending notice, which the server sends it when a dynamic workflow run ends. The first such idle with no run open therefore means the work is done, unless the client's own request, such as an interrupt, caused that idle. The agent may launch another run during its turn on the notice, so recheck the open runs. In Python, where `open_runs` holds the IDs of runs created but not ended:

```python
case "session.status_idle":
    if not open_runs and event.stop_reason.type == "end_turn":
        break
```